CMEK (customer-managed encryption keys) on the Claude Platform encrypts certain data at rest, meaning stored data, with a key that belongs to the customer organization. That key is held in the organization's cloud key management service, or KMS. Anthropic names two services that can fill this role: AWS KMS and Google Cloud KMS.